**The right word in the wrong config slot**

A logistics firm's route-planning service reads its Claude API settings from a config file. Wanting `claude-fable-5-2` to decide for itself when a request deserves deliberation, an engineer replaces `high` with `adaptive` on the line that holds the effort level.

The value is in the wrong place. `adaptive` is a thinking type, not an effort level. Thinking is the work Claude does before it answers, and it is configured through the `thinking` field. With adaptive thinking, Claude determines for each request whether to think. Effort is a separate setting that determines how many tokens Claude spends on the whole response, including how often and how deeply it thinks, and `high` is one of its levels.

The fix is to restore an effort level on the effort line and use `adaptive` only as the thinking type.